A game studio's build tool exists only for Windows, so the administrator gave its local server a path for Windows alone. Artists on Macs then noticed that Claude Code had dropped the MCP servers they added themselves.

```json
{
  "name": "build-tool",
  "transport": "stdio",
  "platformOverrides": { "win32": { "command": "C:\\Build\\build-mcp.exe" } }
}
```

In Claude Desktop on 3P, a `stdio` (local command) entry in `managedMcpServers` whose `command` comes only from `platformOverrides` runs only on operating systems that have a `command`. On the others its `toolPolicy` does not apply, yet it still counts as a managed server. Claude Code therefore drops user-added MCP servers there, and no other entry can use the name `build-tool`. Older versions, and some later ones, drop a local entry with no `command` of its own, so until all devices are updated the Windows values belong in the entry itself.